Return-policy exceptions, complicated warranty claims and detailed billing questions all belong to the stretch of service work that follows a customer's first message and precedes the final outcome. Companies had two ways of coping. Large ones with AI teams spent a lot of engineering time on one-off automations that reached only the easiest cases, and smaller ones had staff work through requests individually. According to Anthropic's case study, this is the work that Zendesk's Claude-powered custom agents are aimed at.